**Q: How many prompt and agent hooks can Claude Code run at once? We fan out to a lot of sub-agents and I want to know where the ceiling sits.**

Since Claude Code 2.1.312, prompt and agent hooks run at most 24 at a time per session. Sub-agents are included in that count, so hooks from your sub-agents share the session's 24 with everything else. On top of those, at most 12 more may run that have waited longer than their event's timeout. The same release set a floor on the hook `timeout` value: a `timeout` under 1 second now counts as 1 second.